**Briefing for administrators: Claude Code 2.1.84 to 2.1.86**

This briefing lists changes in three Claude Code releases that affect people who run the tool for a team or an enterprise.

**Plugin policy.** Starting with 2.1.85, a plugin blocked by organization policy in `managed-settings.json` cannot be installed or enabled, and marketplace views hide it. One release earlier, 2.1.84 introduced the `allowedChannelPlugins` managed setting, with which team and enterprise admins define an allowlist of channel plugins.

**Telemetry.** Release 2.1.85 put `tool_parameters` in OpenTelemetry tool_result events behind a switch. The field appears only when this variable is set:

```bash
OTEL_LOG_TOOL_DETAILS=1
```

**Request headers.** Two headers were added to API requests. `x-client-request-id` arrived in 2.1.84 and is intended for debugging timeouts. `X-Claude-Code-Session-Id` followed in 2.1.86, so that a proxy can aggregate requests by session without parsing the request body.

**Pinned models on third-party providers.** Organizations on Bedrock, Vertex or Foundry that pin a default model gained new environment variables in 2.1.84. The `ANTHROPIC_DEFAULT_{OPUS,SONNET,HAIKU}_MODEL_SUPPORTS` family, with one variable each for Opus, Sonnet and Haiku, overrides Claude Code's detection of effort and thinking capabilities for the pinned model. The `_MODEL_NAME` and `_DESCRIPTION` variants customize the label shown in the `/model` picker.

**Minimum versions.** The channel plugin allowlist, the debugging header and the model variables need 2.1.84. Enforcement against blocked plugins and the telemetry gate need 2.1.85, and the session header needs 2.1.86.